**What nonprofit staff should hear first about an AI policy**

Donor communications, grant research and administrative tasks are examples of work that nonprofit staff can do with AI tools, and permitted work of this kind belongs at the front of a staff presentation. The limits on AI use come afterward. A manager introducing an AI usage policy drafted with Claude finds this ordering recommended in Claude Academy's "Generate an AI policy" use case, under the heading "Start with approved use cases before restrictions."